**Q: How do I check in Python that the JSON Claude returned in my prompt eval is valid?**

Try to load it with the built-in `json` module and turn the result into a score. This is the JSON validator for a code grader, the programmatic check in a prompt evaluation:

```python
import json

def validate_json(text):
    try:
        json.loads(text.strip())
        return 10
    except json.JSONDecodeError:
        return 0
```

The function strips surrounding whitespace from Claude's output and passes it to `json.loads()`. If the text parses, the test case gets 10 for syntax. If `json.loads()` raises `json.JSONDecodeError`, the function returns 0. This only confirms that the JSON parses; a model grader judges whether the content addresses the task.